**We're upgrading self-hosted Claude Managed Agents to 0.20.0 on Kubernetes. Our sandboxes sit behind network policies, so I consider outbound traffic handled. Anything else security-wise?**

Two checks belong on your list, and one of them concerns those policies. With some network plugins, pings get past network policies, which means a sandbox might be able to send data out inside pings. Having policies in place doesn't settle the question, so verify that pings from sandboxes are really blocked on your cluster.

The other check applies on both Kubernetes and Docker Compose. Releases before 0.20.0 could expose secrets, so work out which of yours need to be replaced as part of the upgrade.